A dog-grooming shop has its payroll system linked, and the connection shows as active. When the owner asks for this week's run, the system reports that it has employees but returns none of them. The payroll-prep skill in Anthropic's small-business plugin tells Claude not to stage a run from such a source, because "a connected badge is not data." Claude says that the source is not delivering and switches to the spreadsheet path: the owner uploads her timesheets, and Claude produces a validated run sheet, the person-by-person record of hours, pay and flags. The same path serves an owner with no payroll connector at all. The skill tells Claude not to treat a missing connector as a blocker, since a spreadsheet in and a validated run sheet out is a designed path.